**Can a Claude Code artifact with live connector data go on a public link?**

Yes, with a limit. A connector-backed artifact, meaning a page published from Claude Code to claude.ai that calls MCP connectors when viewed, can be shared within your organization or publicly, as your plan and organization settings allow.

Connector calls don't run for a viewer who opens the public link without signing in to claude.ai, and they don't run for a viewer from outside your organization. Those people get the page without its live sections, so a public link won't show them current data.

Connector calls from artifacts are available on Pro, Max, Ultra, Team, and Enterprise plans and require Claude Code v2.1.209 or later.